The Base Case (Risk-Adjusted) in the datapack-builder skill, part of the investment-banking plugin in Anthropic's financial-services repository, applies conservative adjustments to management projections based on company-specific risk factors. Revenue growth takes a haircut reflecting execution risk and historical forecast accuracy. Margin expansion is moderated using industry benchmarks and operating leverage. Capex assumptions rise if growth-dependent, working capital requirements are added if understated, and synergy realization is delayed if applicable, based on integration complexity. All adjustments are documented with rationale and supporting analysis.